**Annotated request: the smallest Python call that enables tool result clearing**

This Claude API call, written with the Python SDK, gives Claude Opus 5.6 a web search tool and switches on one strategy of context editing, the beta feature that clears selected content from conversation history.

```python
response = client.beta.messages.create(
    model="claude-opus-5-6",
    max_tokens=4096,
    messages=[{"role": "user", "content": "Find recent news on battery recycling"}],
    tools=[{"type": "web_search_20250305", "name": "web_search"}],
    betas=["context-management-2025-06-27"],
    context_management={"edits": [{"type": "clear_tool_uses_20250919"}]},
)
```

**`betas`.** This argument supplies the beta header `context-management-2025-06-27`, which a request needs in order to enable context editing. The beta supports two kinds of clearing, one for tool results and one for thinking blocks.

**`tools`.** Search results illustrate the content that tool result clearing targets. Like file contents, they stop being needed once Claude has processed them, which makes this strategy the best fit for agentic workflows that lean heavily on tools.

**`context_management`.** The `edits` list names `clear_tool_uses_20250919` and nothing else, so the remaining configuration options take their default values. The strategy activates when the conversation context grows beyond its threshold. The API then works through tool results from the oldest forward, clears them automatically, and leaves placeholder text where each one stood so that Claude can tell it was removed.

**What is absent.** The edit does not set `clear_tool_inputs`. By default only results are cleared, so the tool calls and their parameters remain in the history. Setting `clear_tool_inputs` to `true` would have the API clear those calls together with the results.